A food-truck fleet's route planner has four tools. One queries a parking service that has shut down, and the developer is hunting for a way to delete just that entry.

With Claude Managed Agents, the answer is to send the list as it should end up. On an agent update (`POST /v1/agents/{id}`), the array fields `tools`, `mcp_servers` and `skills` are never merged. Whatever array arrives becomes the whole stored array. The developer therefore sends `tools` containing the three entries to keep, and the fourth is gone. Adding works the same way: sending only a new entry would drop all the others.

Sending `null` or `[]` empties a field, and leaving it out preserves it. This body removes every skill and does nothing to `tools` or `mcp_servers`:

```json
{"skills": []}
```